A marketing manager is preparing a board update and has two revenue figures, one for the whole company and one for the web store. He needs to know which belongs in the ad-return calculation and whether to mention the other.

Anthropic's Small Business plugin settles this in its chain-seams guide. A total may be passed from one step to the next as context, but a skill that measures a narrower universe must never compute a ratio with it. Every rate (return on spend, conversion, revenue per channel, share of product) is computed against the base that the channel can actually touch, and the output names both figures. The guide's model wording is: "Online revenue was USD 23,653 of the quarter's USD 971,794. Ad return below is against the online figure, because that is the only revenue these campaigns could reach." With that statement attached, a board reads the number correctly.